# Worked example: releasing sales-toolkit 1.5.0 through the Plugins API

An administrator at a Claude Enterprise organization maintains `sales-toolkit`, an organization-owned plugin in a `manual` marketplace. The new build adds a command. Using the Python SDK and an Enterprise Admin API key with `write:plugins` and `read:plugins`, she uploads the zip archive and prints the history.

```python
import anthropic

client = anthropic.Anthropic()
plugin_id = "plugin_01Hq3vX8kZcN2mB7pR4tY9wL"

with open("dist/sales-toolkit.zip", "rb") as archive:
    version = client.organization.plugins.versions.create(
        plugin_id,
        files=[archive],
        release_notes="Adds the call-prep command.",
    )

versions = client.organization.plugins.versions.list(plugin_id, limit=50)
for v in versions:
    print(f"{v.id}: {v.manifest_version}")
```

The archive is opened in binary mode and passed in the `files` list. The loop needs no paging code, since the SDK requests more pages as iteration proceeds.

What members see next depends on the pin, which holds a plugin to a chosen served version.

**Case A: pinned.** Version 1.5.0 is stored, and members stay on the current version until someone chooses the new one. She can do so herself:

```python
client.organization.plugins.update(plugin_id, served_version_id=version.id)
```

**Case B: not pinned.** Version 1.5.0 is normally served once it is stored, with no further call. If content scanning is on, members can lose the plugin.

**Case C: not pinned, yet not served.** This outcome is rare. It can arise when a colleague has saved a version in claude.ai that is still waiting for its content scan. The `update` call from case A can serve 1.5.0 here too, with the side effect that the plugin becomes pinned and later uploads are no longer served automatically.